**My Zoom Team Chat bot only runs on my laptop so far. How can Zoom's webhooks reach it while I develop?**

Use ngrok to expose the local server. For local development, the Team Chat webhook guide in the partner-built Zoom plugin for Claude gives three steps. Install ngrok with npm, point it at the local server on port 4000, and copy the HTTPS URL it produces into Zoom Marketplace with the `/webhook` path included.

```bash
# Install ngrok
npm install -g ngrok

# Expose local server
ngrok http 4000

# Copy HTTPS URL to Zoom Marketplace
# Example: https://abc123.ngrok.io/webhook
```

That URL serves as your development Bot Endpoint URL, the address where Zoom sends its webhook POST requests.